**Q: I figured Claude Code hook matchers always compare against a tool name. So what do I write for the skill and MCP elicitation events?**

The field depends on the event, and these four differ:

- `UserPromptExpansion` filters on command name, so use your own skill or command names.
- `PreSkillShellCommand`, which runs before a shell command in a loading skill, filters on the tool that runs the command: `Bash` or `PowerShell`.
- `Elicitation` filters on MCP server name, so use the names of the servers you configured.
- `ElicitationResult` takes the same values as `Elicitation`.

For the two elicitation events, then, a server configured as `memory` is matched with `memory`. To cover both shells in `PreSkillShellCommand`, write `Bash|PowerShell`.